**I assumed `prependPlugins` just adds my mod on top of whatever Claude Code loads by default. Does the built-in guard stay?**

Only if you name it. In Claude Code managed settings, `prependPlugins` lists the mods that run ahead of users' mods, and setting it replaces the default list. The built-in guard, a policy mod that Claude Code loads ahead of every mod a user installs, must appear in your list as `sec-default@builtin`:

```json
{
  "prependPlugins": ["acme-guard@acme-tools", "sec-default@builtin"]
}
```

Because the guard ships inside Claude Code, it needs no `enabledPlugins` entry, although your own mod (here `acme-guard@acme-tools`) does. Leaving the guard out has a further cost: where it doesn't load, none of its options apply, including `allowManagedModsOnly`.